Lucía heads engineering at a remote-first consultancy with a Claude for Teams organization, and its laptops are scattered across four countries. She cannot copy a policy file onto each one, and she would rather set the Claude Code plugin rules once from a browser.

Server-managed settings fit her case. They are one of three ways to deliver Claude Code's managed settings, the policy that decides which plugins are installed and allowed across an organization. Lucía opens **Organization settings > Claude Code > Managed settings** on claude.ai, at `https://claude.ai/admin-settings/claude-code`, and enters the plugin keys as JSON:

```json
{
  "enabledPlugins": {
    "code-formatter@your-marketplace": true
  }
}
```

She adds a matching `extraKnownMarketplaces` entry there to register `your-marketplace`. Setting these keys requires an Owner role in the Claude organization, so if Lucía lacks that role, someone who holds it has to make the change.